**Our admin told me Anthropic's Code Review lets us pick how deep the review goes separately for each repo, and that Standard is what you get if nobody changes it. Is that right?**

Your admin is correct on both counts. Code Review, generally available to Claude Team and Enterprise organizations, has three review levels: Quick, Standard and Deep. Standard is the default. An admin picks the level for each repository individually, using the Review level menu in that repository's Code Review settings. One repository could be set to Deep and another to Quick, while any repository left untouched stays on Standard.